`replaceHeaders("anthropic-version", version)` overrides the API version from inside an interceptor in the Claude API Java SDK release for API version `2026-10-21`. By the time interceptors run, the client has already put its default `anthropic-version` on the request, so your version has to replace it:

```java
request.toBuilder()
    .replaceHeaders("anthropic-version", version)
    .build();
```

Avoid `putHeader` here. In this release it adds your version as a second value next to the default.